**To send prompts to Claude from my backend, should I be using an Admin API key?**

No. An Admin API key manages an organization, while the key that calls Claude is a Developer API key. That is a secret you create in the Claude Console and send with each request.

Before making one, check whether your backend needs a key at all, because Claude Platform also offers authentication methods that don't use one. A Developer API key suits two situations: a tool that requires a key, and a server where no identity provider is available. If your backend fits neither case, look at the keyless methods first.